**Q: We've run Claude Sonnet 5.5 with thinking off for months. Now I want to try `xhigh` effort on our harder jobs. How should I set up the Claude API request?**

Switch those jobs to adaptive thinking. On Claude Sonnet 5.5, as on Claude Opus 5 and Claude Haiku 5.5, the `xhigh` and `max` levels of `output_config.effort` aren't accepted while thinking is off, and the request fails with a 400 `invalid_request_error`.

There are two ways to get adaptive thinking on these models. One is to drop the `thinking` parameter from the request. The other is to name the type explicitly:

```json
{
  "thinking": {"type": "adaptive"},
  "output_config": {"effort": "xhigh"}
}
```

Jobs that must keep thinking off (`"between_tools"` on Claude Sonnet 5.5) need to stay at `high` effort or lower.